In the Common Room plugin's Contact Signals guide, part of the contact-research skill in Anthropic's knowledge-work-plugins repository, community and event activity both count as engagement. The guide treats a community post or reply as a high engagement signal, meaning that the contact has a question, a problem or an idea. For events, it counts both registering and attending, and it describes either as a "Strong engagement and intent signal".